The head of IT at a publishing house has years of records in the ticketing system his team already uses. He is interested in an AI-based service tool but doesn't know whether adopting one means abandoning what he has.

With Serval, the Claude Marketplace listing describes two routes, summed up as "Replace or extend your ITSM." ITSM stands for IT service management. To replace the current system, a team manages requests, incidents, problems, changes, and assets in Serval itself. To extend it, the team keeps its existing system and syncs bi-directionally, meaning in both directions, with Serval. Serval is an AI-native service management platform powered by Claude, and these capabilities are the provider's own description. The head of IT can therefore consider either moving those five kinds of work into Serval or connecting it to the system already in place.